A developer building a hotel booking assistant in .NET wants the front desk screen to show two different messages: one when Claude's service rejects a request, and another when the lobby computer has lost its network. Right now a single catch-all block hides the difference.

The Anthropic C# SDK separates these cases by exception type. `AnthropicApiException` is thrown when the Claude API answers with an error response, and `AnthropicIOException` is thrown when the SDK can't connect to the API. Both types, along with the SDK's other exceptions, extend `AnthropicException`, which makes that base class a suitable last catch.

```csharp
try
{
    var message = await client.Messages.Create(parameters);
}
catch (AnthropicApiException)
{
    Console.WriteLine("The API returned an error.");
}
catch (AnthropicIOException)
{
    Console.WriteLine("Could not connect.");
}
catch (AnthropicException)
{
    Console.WriteLine("Another SDK failure.");
}
```

Here `client` is an `AnthropicClient` and `parameters` is a `MessageCreateParams`.